A request for a replacement MCP tunnel credential in Claude Enterprise might read: "Please make a new token with today's date in its name, pass it to me through our secrets manager, and don't revoke the current one yet." Each part has a reason. No two tokens can share a name, the value appears a single time, and revoking early would disconnect installs still using the old token. The person who acts on it is an Owner or Primary Owner, who works in the **Connect tokens** area of the tunnel's page, reached in claude.ai through **Organization settings > Tunnels**.